The auxi plugin for Claude, which works in an open PowerPoint presentation, includes the following among its listed tools:

```
get_asset_folders
get_bio_filters
get_tombstone_filters
insert_asset
insert_bios
executive_summary
find_features
```

Inserting bios, tombstones and library slides with auxi requires an admin to have set up the organization's content library in auxi beforehand.